`resources/templates/list` is the Model Context Protocol (MCP) method a client uses to list a server's resource templates. In this 2026-07-28 example request, `params` holds only `_meta`, which carries the protocol version, the client's name and version, and an empty client capabilities object, each under an `io.modelcontextprotocol/` key.

```json
{
  "jsonrpc": "2.0",
  "id": "list-resource-templates-example",
  "method": "resources/templates/list",
  "params": {
    "_meta": {
      "io.modelcontextprotocol/protocolVersion": "2026-07-28",
      "io.modelcontextprotocol/clientInfo": {
        "name": "ExampleClient",
        "version": "1.0.0"
      },
      "io.modelcontextprotocol/clientCapabilities": {}
    }
  }
}
```